A video game studio hosts two MCP servers: a build server, and a crash report server whose URL sits beneath the build server's path. The operator of the studio's self-hosted Claude Managed Agents deployment asks the Keycloak administrator what to list for the realm that issues build server tokens.

The answer is the build server's full URL and nothing else. For a Keycloak realm that accepts workload authorization grants, the operator lists only that one MCP server, and no other server may be under its path. The studio's layout breaks the second condition, so it has to change before this listing is made.

The administrator passes this on while briefing the operator during realm setup. Since each realm serves just one MCP server, the crash report server needs its own realm too.